**I figured live previews in Claude Managed Agents need one of the newest models. We're on `claude-sonnet-4-6`. Do we have to upgrade?**

No upgrade is needed, because `claude-sonnet-4-6` is supported. Event deltas, the beta feature that previews an agent's text during generation, support these models:

- Fable: `claude-fable-5-2`, `claude-fable-5-1`, `claude-fable-5`
- Mythos: `claude-mythos-5-2`, `claude-mythos-5-1`, `claude-mythos-5`, `claude-mythos-preview`
- Opus: `claude-opus-5-6`, `claude-opus-5-5`, `claude-opus-5`, `claude-opus-4-8`, `claude-opus-4-7`, `claude-opus-4-6`, `claude-opus-4-5-20251101`
- Sonnet: `claude-sonnet-5-6`, `claude-sonnet-5-5`, `claude-sonnet-5`, `claude-sonnet-4-6`
- Haiku: `claude-haiku-5-5`, `claude-haiku-4-5-20251001`

You still have to opt in on each stream connection by adding the `event_deltas[]` query parameter.